**Q: Go SDK for MCP: still draft-07 only?**

No. SEP-1613, the Model Context Protocol (MCP) proposal created on 2025-10-06 that established JSON Schema 2020-12 as the default dialect for schemas embedded in MCP messages, reported that the MCP Go SDK had completed an explicit implementation of 2020-12. The proposal said this was confirmed in the discussion on PR #655. The Go SDK's use of 2020-12 was also one of the ecosystem reasons the proposal gave for choosing that version over draft-07.

SEP-1613 has Final status and is preserved as a historical record, which means that protocol changes made after it was finalized are not reflected in it. Check the current MCP specification and changelog for binding requirements.